Approving or rejecting edits to a Workday Extend app happens in the IDE when Claude Code delegates the work to Workday's agent. The Developer Agent panel in VS Code or Cursor shows the session live, and each gated edit waits there for the developer to accept or refuse it. Afterwards, a summary of what changed comes from Claude. This review flow is part of the Workday Developer Agent plugin for Claude Code.